**Q: Hi! I'm streaming Claude responses in Python and I'd love to show how many tokens the thinking has used so far. Is there anything for that?**

There is a beta for exactly that. Version 0.104.0 of the Anthropic Python SDK, released on 2026-05-21, added support for the thinking-token-count beta. With it, the thinking block deltas, which are the incremental pieces of a thinking block that arrive while you stream, carry an estimated number of tokens. Keep two conditions in mind. The figure is an estimate rather than an exact count, and the feature was released as a beta that applies when streaming.